**Q: Where does `/ip-legal:clearance` save its memo?**

A: That depends on whether a matter is active. The `clearance` skill, the first-pass trademark triage in the ip-legal plugin of Anthropic's claude-for-legal repository, uses the matter folder when matter workspaces are enabled and a matter is active:

```
~/.claude/plugins/config/claude-for-legal/ip-legal/matters/<matter-slug>/outputs/clearance-<mark-slug>-YYYY-MM-DD.md
```

Otherwise it writes to the plugin's general outputs folder and surfaces the path to the user:

```
~/.claude/plugins/config/claude-for-legal/ip-legal/outputs/clearance-<mark-slug>-YYYY-MM-DD.md
```

The file name follows the same pattern in both places, built from the mark's slug and the date. If a matter is active, the skill also appends a one-line entry to that matter's `history.md`.